Rafael, a fitness coach, pays for Claude through Google Play. He upgraded to the Claude Ultra plan in the middle of his billing period and expected a reduced first charge to account for the time he had already paid for. Instead he was billed the whole amount, and his next renewal date looks oddly late.

Both things are how Google Play upgrades work. A subscriber who subscribed through Google Play is charged the full price of the new plan at the time of the upgrade. The unused value of the previous plan isn't lost: it is converted into extra days on the new plan. As a result, the renewal date lands a few days later than a full month.

Rafael's late renewal date is where his leftover value went. His charge may also differ from the $200 web price, since mobile pricing may vary by app platform.